Claude Code can be complex to install where there are restrictions on package installations, according to PwC partner Ussama Baggili. For its training session, PwC got the setup down to a single-line script that people could run to get everything installed. Baggili told Anthropic that the firm had also dealt with the security hurdles in advance, because he wanted participants to be able to do more with Claude Code immediately: "Not tomorrow, not next week."